**Q: As far as I know, the TypeScript Agent SDK just runs Claude Code as JavaScript bundled in the package. Is that still how it works?**

That description is out of date. Version 0.2.113 of the Claude Agent SDK for TypeScript changed the SDK to spawn a native Claude Code binary instead of bundled JavaScript. The binary is delivered through a per-platform optional dependency, so each platform has its own package carrying the executable.

If you compile your app with `bun build --compile`, version 0.3.144 added help for this setup: the `@anthropic-ai/claude-agent-sdk/extract` export. You import the platform native binary with `with { type: 'file' }`, call `extractFromBunfs(binPath)` to copy it out of the compiled executable's virtual filesystem, and pass the result to `options.pathToClaudeCodeExecutable`.